A kitchen remodel estimator alternates between reading manufacturer pages and calling the contractor's own labor-rate tool. Its developer keeps a retrieval counter that resets on every HTTP call, and the counter disagrees with the API, which refuses fetches earlier than expected.

The counter tracks the wrong unit. On the web fetch tool in the Claude Messages API, `max_uses` limits fetches per turn, and one turn can span several requests. A request continues the current turn in two cases: it resumes after `pause_turn`, or its last message holds nothing but `tool_result` blocks, as when the app returns labor rates. Fetches from the turn's earlier requests keep counting. The ones Claude ran from code execution through dynamic filtering (code that trims fetched content, `web_fetch_20260209` or later) are excluded. Separately, resuming with a resumption token under Resumable Messages (beta) makes the limit per request.